Parallel tool execution, where Claude's latest models run independent tool calls at the same time, can be turned down with a prompt as well as up. A single sentence that asks for one operation at a time is the sample for reducing it:

```text
Execute operations sequentially with brief pauses between each step to ensure stability.
```

The line is useful when concurrency is a burden, for example when bash commands running in parallel bottleneck system performance.